A persisted `last_id` keeps a Compliance API chat export current for a Claude Enterprise organization. After an organization-wide List chats walk with `order_by=updated_at`, the exporter stores the final page's `last_id` and supplies it as `after_id` on the next run. A chat reappears ahead of that saved cursor when it receives a new message, moves into or out of a project, or is deleted in claude.ai. Other edits, a rename for instance, are not guaranteed to bring it back. Results should be processed idempotently, keyed by chat `id`.